**Restricting what a subagent can reach**

Keeping a Claude Code subagent away from shell commands or other capabilities cannot rely on an approval step at launch, because starting a subagent triggers no permission prompt. Your permission rules are applied later, to the tool calls the subagent makes while working. For restrictions that hold from the start, add deny rules in settings or shorten the subagent definition's `tools` field. Omitting Bash from that field is one example.